**What comes back after I replace the IP allowlist with the Claude API?**

I'm writing the parser and haven't made a live call yet. Is it just an empty success?

**Answer:** You get the allowlist itself. A successful call to the beta Replace IP Allowlist endpoint (`POST /v1/organizations/ip_allowlist`) returns a `BetaIPAllowlist` object, which represents the organization's IP allowlist. An example 200 response:

```json
{
  "enforcement": {
    "admin_access": {
      "type": "any_address"
    },
    "type": "enabled"
  },
  "ip_ranges": [
    "192.0.2.0/24",
    "2001:db8::/48"
  ],
  "ip_ranges_version": "308c1d686d21b8f5ba8ad995ce27a5c68ffb2278b0979e6446406b4fdb02a5ae",
  "type": "ip_allowlist"
}
```

It has four top-level fields: `enforcement`, `ip_ranges`, `ip_ranges_version` and `type`. The ranges come back normalized, and the returned `ip_ranges_version` can be the basis for your next replace.